**One function in place of hand-assembled prompts**

Kwame works on a marketplace for used musical instruments. He has been gluing each listing comment and the site rules together by hand before every test, and he wants something he can call from his Python code.

The Claude Cookbook recipe "Building a moderation filter with Claude" (published March 3, 2024) packages the job as `moderate_text(user_text, guidelines)`, built on Anthropic's Python SDK:

```python
from anthropic import Anthropic

client = Anthropic()
MODEL_NAME = "claude-haiku-5-5"

def moderate_text(user_text, guidelines):
    prompt_template = """
You are a content moderation expert tasked with categorizing user-generated text based on the following guidelines:
{guidelines}
Here is the user-generated text to categorize:
<user_text>{user_text}</user_text>
Based on the guidelines above, classify this text as either ALLOW or BLOCK. Return nothing else.
"""
    prompt = prompt_template.format(user_text=user_text, guidelines=guidelines)
    response = client.messages.create(
        model=MODEL_NAME,
        max_tokens=1024,
        output_config={"effort": "low"},
        messages=[{"role": "user", "content": prompt}],
    )
    return "".join(block.text for block in response.content if block.type == "text").strip()
```

The `format` call fills both placeholders in the template. The finished prompt then goes to `claude-haiku-5-5` as a single user message, with `max_tokens` set to 1024 and effort set to `"low"` inside `output_config`. Kwame passes a comment and his rules as two strings and receives the label.